Admin is the Claude Console role that Enterprise Frontier Safeguards (beta) setup requires on Claude Platform on AWS. To get it:

1. Open the **Claude Platform on AWS** service page in the AWS Console.
2. Select **Admin**.
3. Click **Sign in**.

This sign-in should come before following any link to the Claude Console, because a link opens in the Anthropic organization that the browser is signed in to at the time.